**MCP Roots: guidance for new and existing implementations**

Roots is a Model Context Protocol (MCP) feature that lets clients expose relevant filesystem directories and files to servers. Since it is deprecated as of protocol version `2026-07-28`, the specification says new implementations SHOULD NOT adopt it. Implementations that already use Roots SHOULD migrate away from it. Three replacements are named for conveying directories or files: tool parameters, resource URIs, and server configuration.